Someone who wants to try Anthropic's computer-use-best-practices agent (a macOS quickstart in the claude-quickstarts repository) without letting it touch their desktop can run it browser-only. A task such as visiting a random Wikipedia page three times, taking screenshots and summarizing them suits this mode. The switch turns the `computer` tool off completely, and it is the environment variable `CU_ENABLE_COMPUTER_USE_TOOLS` set to `false` ahead of the command:

```bash
CU_ENABLE_COMPUTER_USE_TOOLS=false python -m computer_use "..."
```